The author of a water-utility maintenance assistant has picked her backup. If Claude Fable 5.2 (`claude-fable-5-2`) declines an operator's question, Claude Opus 4.8 should answer it. Her Go service runs on Claude Models on Google Cloud (Anthropic managed), and she needs the exact field shape.

This is server-side refusal fallback, a beta in which the named model re-serves a policy decline within the same call. In the Claude Go SDK, `Fallbacks` is a union whose `OfBetaFallbackArray` variant holds the list, and the beta must accompany it:

```go
params := anthropic.BetaMessageNewParams{
    Model:     "claude-fable-5-2",
    MaxTokens: 16000,
    Betas:     []anthropic.AnthropicBeta{anthropic.AnthropicBetaServerSideFallback2026_07_01},
    Fallbacks: anthropic.BetaFallbacksParamUnion{
        OfBetaFallbackArray: []anthropic.BetaFallbackParam{{Model: anthropic.ModelClaudeOpus4_8}},
    },
    Messages: []anthropic.BetaMessageParam{ /* ... */ },
}
resp, err := client.Beta.Messages.New(ctx, params)
```

Her platform qualifies, as does the Claude API. The parameter is documented only for those two, and other platforms use the `lib/betafallback` middleware.